After a late shift in an unfamiliar town, a touring sound engineer named Marco wants dinner and can't name the neighborhood he is standing in. Instead of typing street names, he can let the Claude iOS app use his device's location. He asks, "Find good restaurants near me that are open now." Claude requests location access if it hasn't already been granted, offering Allow once, Always allow or Don't allow. It then makes suggestions based on where he is, which he can view on a map and get directions to. Claude accesses the current location only when it is relevant to the request.

The plan matters here. Members of Team or Enterprise plans can't access the location tool at this time, so a colleague on a company Team plan couldn't do the same.